**When a piece of a document lacks enough context**

Retrieval problems can arise in a document-backed Claude application when a small piece of a larger document lacks sufficient context by itself. Those pieces exist because documents are usually divided into smaller chunks so that they can be retrieved efficiently. This chunking is the typical practice in traditional Retrieval Augmented Generation (RAG). It serves many applications well, so the limitation concerns context-poor chunks specifically and not every RAG system.